**The Claude gift subscription redemption email**

The redemption email for a Claude gift subscription is the message the recipient opens in order to click "Redeem your gift." When it doesn't appear, the first place to check is the spam or junk folder. If it isn't there either, the recipient should ask the person who sent the gift to confirm the email address or to resend the gift link.